Should two adjacent results of an async tool call be combined, or should one be discarded? In the Claude Messages API, look at the earlier one. A progress update gets combined with its successor into a single `tool_result` that keeps both outputs and takes its `status` from the newer result. A final result stays as it is, and the newer result goes. A call's first running result follows different steps. These repairs clear the 400 error `each tool_use must have a single result`, which appears when no response from Claude separates the two.